A team running a customer-support chatbot has three kinds of Claude traffic: live replies, a check of how large each prompt is before it goes out, and an overnight job that labels thousands of old tickets. They are moving from Claude API version `2023-06-01` to `2026-10-21` and planned to fix only the live replies.

That plan misses two paths. The Messages API breaking changes in `2026-10-21` cover `POST /v1/messages`, token counting, and each request inside a Message Batch created with `2026-10-21`. The rejection of `document` blocks placed directly in `assistant` messages and of non-empty `citations` arrays on `user` text blocks therefore reaches all three, and `temperature`, `top_p` and `top_k` have to leave the batch requests as well as the live ones. The team should review the code that builds the counting calls and the batch entries too, then test the integration against `2026-10-21` before release.